Should a paging loop sleep and try again, or pack up for the night? A developer at a music-streaming service faces that choice when a 503 interrupts a job that copies engineers' session history into a team wiki.

For the Claude Compliance API's local session endpoints (local sessions run on users' machines), the last words of the error message are the guide:

- **`Try again shortly.`** ends two bodies, the one about the index being unavailable and the one about captured content. Retry with exponential backoff and resend the same `page` cursor, since the failed request delivered no data. Captured content errors can persist if a customer-managed encryption key is unusable.
- **`Try again later.`** ends the retention overrides body. That condition can continue for an extended period, so the job should not keep its walk through the pages open while waiting. It should return to the affected work on a later run.